**Q: I never know how much background to put in a prompt. In which situations is it worth explaining myself?**

Four situations call for context, according to Anthropic's "Best practices for prompt engineering for 2026." Provide it when you are explaining the purpose or audience of the output, when you are clarifying why certain constraints exist, when you are describing how the output will be used, and when you are indicating what problem you're trying to solve. The list belongs to the technique the article names "Provide context and motivation." Its premise is that telling an AI model why something matters helps it understand your goals and respond in a more targeted way.